**When someone uploads our logo files or a screenshot to build a design in Claude, that's thrown away once the session ends, isn't it?**

No, uploads are kept. On Claude Team and Enterprise plans, the design assets, brand guidelines, screenshots, and other materials that users upload while creating designs and docs are stored persistently. They fall under the same data retention and deletion policies as other Anthropic products for organizations. On an Enterprise plan, a custom retention period can also cover artifacts. One limitation to know about storage is that Claude Design doesn't currently support data residency requirements.